Three months after his teams began having Claude Code run tests and builds on its own work, a director of engineering has to report whether the change helped. Anthropic's AI-native SDLC playbook calls this practice the feedback-loop play and names the measures for it. The leading indicator is the first-pass CI success rate for agent-written changes, something the CI system already supports. Two lagging indicators follow. Review time per pull request comes from the PR metadata, and the playbook expects it to fall once the tests catch what reviewers used to catch. Change failure rate comes from an incident tracker. The director can therefore build his report from three systems: CI for first-pass success, PR metadata for review time, and the incident tracker for failed changes.